**Trimming list results to a few fields with `ant`**

Suppose you want only the ID, name and model of every Managed Agent (beta) rather than the full objects. With Anthropic's `ant` CLI for the Claude API, you write a path in GJSON, a query syntax for JSON, that describes a single item, and `ant` runs it against every item in the list. No `jq` step is needed. The flag that does this is `--transform`:

```sh
ant beta:agents list --transform '{id,name,model}' --format jsonl
```

Write the path against the outer page object only when you pass `--format raw`, because that format switches the flag from per-item to whole-page evaluation.